A puzzle-design studio's level generator saves every partial reply so that an interrupted job can pick up later. Its home-made approach copies whatever reasoning Claude had produced and sends it back in the next request. After the studio turned on Resumable Messages in the Claude API, one interrupted reply had no reasoning to copy.

That is the expected result when a response stops in the middle of thinking. With Resumable Messages on, an unfinished `thinking` block is left out of `content`. It has no signature, and it can't be sent back. Only the token continues it. The generator should store the Resumable Messages token and continue from that, and it should not try to rebuild the partial block from saved text. An absent `thinking` block in this case does not mean Claude skipped thinking.